The data-explorer template is one of the templates that ship with the playground skill in the Playground plugin for Claude Code. It lives at `plugins/playground/skills/playground/templates/data-explorer.md` in the GitHub repository anthropics/claude-plugins-official. A playground is a self-contained HTML file with interactive controls, a live preview and a copyable prompt. This particular template applies when the playground is about data queries, APIs, pipelines or structured configuration. The cases it names are SQL builders, API designers, regex builders, pipeline visuals and cron schedules.